**Renamed identifiers in the `anthropic` Python SDK 1.x**

`BetaBase64PDFBlockParam`, `READ_MAX_BYTES`, `Transport`, `AsyncTransport` and `ProxiesTypes` are 0.x names that break on the `anthropic` Python SDK 1.x. The first two have direct successors, `BetaRequestDocumentBlockParam` and `DEFAULT_MAX_FILE_BYTES`. The other three are replaced by names from `httpx2`, the maintained fork of `httpx` that 1.x uses for HTTP.

```text
BetaBase64PDFBlockParam                    -> BetaRequestDocumentBlockParam
READ_MAX_BYTES                             -> DEFAULT_MAX_FILE_BYTES
Transport / AsyncTransport / ProxiesTypes  -> httpx2 names
```